**We run several Claude models with `tool_choice` on `auto`. Could you rank them by fixed tool overhead?**

The overhead is the system prompt that the Claude API adds when at least one tool is provided. These counts hold for `tool_choice` of `auto` or `none`:

| Tokens | Claude models |
| --- | --- |
| 285 | Opus 5.6, Sonnet 5.6 |
| 286 | Opus 5.5, Opus 5, Sonnet 5.5, Haiku 5.5 |
| 290 | Opus 4.8 |
| 313 | Opus 4.1, Opus 4, Sonnet 4 |
| 354 | Sonnet 5 |
| 496 | Opus 4.5, Sonnet 4.5, Haiku 4.5 |
| 497 | Opus 4.6, Sonnet 4.6 |
| 675 | Opus 4.7 |

Tool definitions are billed in addition. Opus 4.1, Opus 4, Sonnet 4.5 and Sonnet 4 are retired except on certain cloud platforms.